Exiting at the first error can cut a script off from a Claude Managed Agents session (beta) that goes on to retry. A shell loop built on Anthropic's `ant` CLI should instead print `error.message`, falling back to `unknown` when the field is absent, and then read the next line from `ant beta:sessions:events stream`. Its exit conditions are `session.status_idle` and `session.status_terminated`. The event handled in this print-and-continue way is `session.error`.